No separate streaming URL needs to be configured for a model gateway on a self-hosted Claude Managed Agents server. For `vertex-raw-predict`, the server substitutes `:streamRawPredict` for the `:rawPredict` ending on its own, which is why `inference.gateway.url` must stay with `:rawPredict`. For `bedrock-invoke`, it attaches `-with-response-stream` to the end of the configured URL. Both rewrites happen when `inference.gateway.streaming` is `true`.

```yaml
inference:
  gateway:
    format: vertex-raw-predict
    url: "https://llm.example.com/{model}:rawPredict"
    streaming: true
```